**"Keep Current Ambiguity": a rejected option in SEP-2260**

Keep Current Ambiguity is the name of the second alternative in SEP-2260, the Model Context Protocol (MCP) proposal created on 2026-02-16. It would have left the transport specification's **SHOULD** language untouched. In the 2025-11-25 Streamable HTTP text, requests and notifications that a server sends before its response to a POST "**SHOULD** relate to the originating client *request*." SEP-2260 rejected leaving that as it was and changed the keyword to **MUST**. The proposal is Final and historical, so the current specification holds the authoritative wording.